**Forced advisor call returns 400. What is the fallback?**

*My executor can't take a forced `tool_choice` for the advisor tool. Alternatives?*

Ask for the call through prompting. In the beta advisor tool on the Claude API, the executor is the model performing the task and the advisor is the more capable model it consults. The approach depends on the executor. An Opus executor calls for Anthropic's prompting guidance on increasing advisor calls on Opus executors. Any other executor can get the mid-conversation nudge, a short reminder sent as an extra user message when the advisor hasn't been consulted yet.

Prompting cannot guarantee a call, so track the real rate. Count the responses containing a `server_tool_use` block named `advisor`.